**A Claude payment that keeps failing after troubleshooting**

Suppose a customer buying Claude has confirmed that the billing location is supported and that the address matches the bank's file. Any required 3D Secure authentication is finished, the payment method is an accepted type, and the funds cover the total. The customer has also retried the transaction and asked the issuing bank about the decline. If difficulties continue after all of that, the next step is to contact Anthropic's support team.